**Looking up the organization ID for a Terraform provider block**

Run `ant auth status`, or open Organization settings in the Claude Console, and the organization's ID is displayed. That ID is what the Anthropic Terraform provider expects in its one mandatory pin on the Claude API. A configuration with several provider blocks needs it in all of them, since none is exempt. The requirement is specific to the Claude API, and the cloud platforms take other arguments. The argument that holds the ID is `organization_id`.